Ownership of `/mnt/memory` should belong to the account that runs your self-hosted Claude Managed Agents (beta) worker, so create the directory and hand it over with `chown`. On macOS, use the separate macOS host preparation steps rather than this fix. A worker whose user cannot create directories there is unable to mount a memory store, and its log shows `cannot create the memory store's folder` along with `the worker host must make this mount path writable`.